A security engineer knows her team keeps a token file in a location the example configuration never mentions. She adds the path so that shell commands cannot overwrite it, then wonders whether Claude itself could still change the file.

Her doubt is justified. The HIPAA settings example for Claude Code, in the anthropics/claude-code repository, states that `denyWrite` binds sandboxed commands, not Claude's own file edits. Each credential path she adds therefore needs an `Edit` rule as well.

The broader instruction is to extend three places in `settings-hipaa.json`: the `Read` and `Edit` rules in `permissions.deny`, the list in `sandbox.filesystem.denyWrite`, and `sandbox.credentials`. They should cover the other shells, `PATH` directories and secrets found on the organization's computers. For her token file, she keeps the entry she made and writes a matching `Edit` rule in `permissions.deny`.